**`VIDEO_SDK_JWT`**

`VIDEO_SDK_JWT` is a runtime-only value for the Zoom UI Toolkit (Video SDK). The UI Toolkit reference of the partner-built Zoom plugin, in Anthropic's knowledge-work-plugins repository, lists it apart from the standard `.env` keys such as `ZOOM_VIDEO_SDK_KEY` and `ZOOM_VIDEO_SDK_SECRET`. Its instruction for this value reads: "Generate server-side and return short-lived tokens to the browser."

```
VIDEO_SDK_JWT
```